Four tools named `draft_in_voice`, `rewrite_in_voice`, `score_voice` and `get_my_voice` appear together under one entry in the Claude marketplace. They belong to a plugin that captures a person's voice from a few real writing samples and returns scored drafts and rewrites in that voice. The plugin is Idiolect.